A publishing house has editors, a small engineering team and a sales group, all using Claude. The operations director wants the engineers to have the coding tool, the editors to have chat and web search, and only the sales group to reach Slack through Claude. So far she has relied on an email asking people to stick to their own tools.

Custom roles, available on Claude Enterprise plans, turn that request into a setting. Each custom role is a set of permissions that grant or restrict capabilities such as chat, Claude Cowork, unified Claude, Claude Code and web search. A role also covers the connectors that the organization has added, such as Slack or Google Drive. She can build one role per kind of work in Organization settings > Roles. The roles apply only to members whose role is set to "Custom."